Project tags, the beta labels that group usage and cost by codes placed on claude.ai projects, are for Claude Enterprise organizations. A Claude Console organization uses a different tool to divide its spend: the Usage and Cost Analytics API, which breaks down cost by workspace. The organization type therefore determines whether cost is grouped by project tag or by workspace.